Imports and keyword arguments break in a grant-application reviewer that feeds PDFs to Claude through a proxy. The developer needs a lookup table for the names that changed in the `anthropic` Python SDK 1.x.

| 0.x name | 1.x replacement |
|---|---|
| `BetaBase64PDFBlockParam` | `BetaRequestDocumentBlockParam` |
| `READ_MAX_BYTES` | `DEFAULT_MAX_FILE_BYTES` |
| `body=bytes` | `content=` |
| `Transport`, `AsyncTransport`, `ProxiesTypes` | the `httpx2` names |

The last row follows from the SDK's HTTP layer moving from `httpx` to its maintained fork `httpx2`. If the reviewer's code starts importing `httpx2` for those types, its manifest should declare `httpx2>=2.0`.

These edits are mechanical. Once 1.x is installed, `pyright` or `mypy` reports nearly every missed call site as a type error, and `python -m compileall -q` over the edited code must pass.